**Get Project Tags (Claude API, beta organization endpoints)**

Get Project Tags is an operation in the Claude API's beta organization endpoints, listed under apps and projects. It retrieves a project's tags. The operation uses the HTTP GET method, and the project is identified in the URL by the `claude_project_id` path parameter, which appears between `projects/` and `/tags`:

```
GET /v1/organizations/apps/projects/{claude_project_id}/tags
```